**Q: Where does the Bedrock token go? I expected a dedicated token option on the normal SDK client, but all I see is the API key field.**

That API key field is the right place. When the standard Anthropic SDK client calls Claude on Amazon Bedrock's `bedrock-mantle` endpoint, the bearer token is passed as the API key. This path handles bearer tokens only, not AWS SigV4 signing.

| Language | Standard client | Token option |
| --- | --- | --- |
| Python | `Anthropic` | `api_key` |
| TypeScript | `Anthropic` | `apiKey` |
| Go | `anthropic.NewClient()` | `option.WithAPIKey()` |
| Java | `AnthropicOkHttpClient.builder()` | `.apiKey()` |
| C# | `AnthropicClient` | `ApiKey` |
| PHP | `Anthropic\Client` | `apiKey` |
| Ruby | `Anthropic::Client` | `api_key` |
| Rust | `Client::builder()` | `.api_key()` |

Also set the base URL to `https://bedrock-mantle.{region}.api.aws/anthropic`.